A ferry operator's agent compares tide tables with the sailing timetable each night, and a webhook handler posts every outcome to the crew chat. After a storm warning, the developer starts the job by hand. The agent works, yet the chat stays empty.

The handler isn't broken. The job is a Claude Managed Agents scheduled deployment (beta header `managed-agents-2026-04-01`), and its `deployment_run.*` webhook events report only scheduled runs: started, succeeded and failed. A manual run, started with `client.beta.deployments.run(id)`, emits none of them.

The manual run still writes a deployment run, the record kept for every trigger attempt, marked with `trigger_context.type: "manual"`. The Python SDK lists those records:

```python
for run in client.beta.deployment_runs.list(deployment_id=deployment.id):
    print(run.created_at, run.session_id or run.error.type)
```

A successful run's `session_id` identifies the session to follow.